**In my catch block I'm trying to find the `tool_use_id` so I can report "invalid JSON" back to Claude as a failed tool result. Where do I get it? Streaming, TypeScript tool runner.**

There isn't one to get. A tool result marked `is_error` has to name the `tool_use_id` of the call it answers. When the streamed tool input is JSON that cannot be parsed at all, the `tool_use` block never completed, so you have no ID to reply to and no way to send that error result.

Re-issue the turn instead. In Claude's TypeScript SDK the failure rejects the runner's `for await` loop. In the catch block, rethrow `Anthropic.APIError` instances, count consecutive failures against a cap, and create a replacement runner from the conversation so far:

```typescript
runner = client.beta.messages.toolRunner({ ...runner.params });
```

Then iterate the new runner, since the consumed one cannot be iterated again.